**Q: If I have the Common Room plugin put someone into a sequence, I get to see the messages and change them beforehand, correct?**

Correct. The Common Room plugin's `compose-outreach` skill can enroll a contact in the right sequence, and the RoomieAI messages that go with it are ones you can review and edit first.

Drafting is the skill's other job. It writes three personalized formats: an email, a call script and a LinkedIn message. The drafts are grounded in Common Room signals and in hooks found through web search, and they are tailored to your company's positioning when that information is available. Sequence enrollment has a prerequisite: a workspace admin must turn it on under Settings → OAuth clients → Allowed actions.